**Our logs are clean, zero failed requests. Could Claude Haiku 5.5's earlier reasoning still be disappearing somewhere?**

Yes. The Messages API can remove Claude Haiku 5.5 thinking blocks (the blocks that hold the model's reasoning) without returning an error in these two situations:

- **A different account sends them.** The blocks work only in the account that produced them or in one linked to it. For any other account, the API drops the block before the model receives it, and the request succeeds.
- **The request goes to Claude Haiku 4.5.** That model can't read Claude Haiku 5.5's thinking blocks, so the API drops them from the request.

Check which account replays your stored conversations, and check whether a router or fallback sends any of them to Claude Haiku 4.5.